On Monday morning a recruiter faces a crowded week. He needs to see his interviews, check who is attending one of them, call off another, and get a new candidate booked.

Six tools in the Calendly listing for Claude, all with the prefix `meetings-`, concern meetings and their invitees, meaning the people invited to them:

```
meetings-list_events
meetings-get_event
meetings-cancel_event
meetings-create_invitee
meetings-list_event_invitees
meetings-get_event_invitee
```

The first three are named for events: listing them, getting one and cancelling one. The last three are named for invitees: creating one, listing those on an event and getting a single one. His errands fall across both halves. The Claude marketplace listing says users can book meetings through simple conversations, so the recruiter adds Calendly to Claude and states each request in plain language.